**Q: Is it true someone at Cyera said Claude Opus 5 has the freshest training data, and that this saves tokens?**

Yes. Joe Tustin, Principal Technologist for Applied AI at Cyera, claimed in Anthropic's case study that "Claude Opus 5 has the most recent training data of any major model." The claim is his and dates from when he was quoted. He raised it because he thinks model knowledge cutoff dates don't get talked about enough. His reasoning was that when a model already knows about a recent API change or a new library version, the user skips the step of explaining it. New information, he said, "is exactly where models get in trouble and trapped," so a recent cutoff prevents delays, wasted time and wasted tokens.